**Choosing a successor model that keeps Claude Opus 5.5 reasoning**

To continue a Claude Opus 5.5 conversation on a different model with its earlier reasoning in use, pick Claude Opus 5.6, Claude Sonnet 5.6, or the 5.1 or 5.2 version of Claude Fable or Claude Mythos. Any other choice, such as Claude Opus 5 or Claude Sonnet 5.5, cannot read Claude Opus 5.5's `thinking` blocks. The Claude API call succeeds with a 200 in that case, but those blocks are left out of it, and the reason reported when the beta header is on is `model_binding_mismatch`.